**When a handful of Claude agent runs cost far more than the rest**

Some agent loops have a small number of runs that become very expensive. Claude Platform's recommended response to that pattern has two parts. One is a session budget in Claude Managed Agents, whose amount is expressed in cents (a $5 budget is written "500"). The other is a spend limit on the workspace, which acts as a backstop for both quality-neutral savings and cost-for-intelligence tradeoffs.